**Q: Surely a leftover `CMA_MAIL__PASSWORD` is harmless if no username is configured? I assumed our self-hosted Claude Managed Agents server would ignore it.**

It doesn't ignore it. When the `CMA_MAIL__PASSWORD` environment variable is set and the `mail.username` setting isn't, the server log shows `the CMA_MAIL__PASSWORD environment variable is set and mail.username is not`. The `check-mail` command reports it too.

Make the two match. Either set `mail.username` so that the password has an account to go with it, or remove the variable. The reverse mismatch, a username with no password, is also an error, with its own message. After the fix, restart the server.